Claude builds a fully interactive application from a described concept, and the result is browsable, clickable and styled to the person's design standards. In Claude Academy's bucket list example, the app offered category filtering across Wonder, Adventure, Craft and Achievement, plus a toggle between Browse and My List views. Each experience card showed a timeframe and a relative cost. Clicking a card added it to the list, and the saved count updated automatically.